**Parallel tool use with the bash tool**

Parallel tool use is the case where one Claude API response holds several `tool_use` blocks. With the bash tool (`bash_20250124`), the application handles such a response under three rules. The commands run in the order they appear. They all run in the same bash session. Their results go back to Claude together, as `tool_result` blocks in a single `user` message.